**Pull request description: cited summaries for board meeting PDFs (Claude Python SDK)**

This change adds a script that asks `claude-opus-5-6` to summarize a PDF stored on disk, with citations enabled so that readers can trace statements back to pages.

*What the script sends.* The file is read as bytes, encoded as base64 and decoded into a string. That string goes in `data` under a `base64` source whose media type is `application/pdf`. A single user message carries two blocks: the `document` block comes first, and a `text` block with the request follows it.

```python
import base64, pathlib
import anthropic

client = anthropic.Anthropic()
pdf_base64 = base64.standard_b64encode(
    pathlib.Path("/path/to/document.pdf").read_bytes()
).decode()

response = client.messages.create(
    model="claude-opus-5-6",
    max_tokens=1024,
    messages=[{"role": "user", "content": [
        {"type": "document",
         "source": {"type": "base64", "media_type": "application/pdf", "data": pdf_base64},
         "title": "Board Minutes",
         "citations": {"enabled": True}},
        {"type": "text", "text": "Summarize this document."},
    ]}],
)
print(response)
```

*What comes back.* The API extracts the PDF's text and divides it into sentences. Each citation has the type `page_location` and carries `cited_text`, `document_index`, `document_title`, `start_page_number` and `end_page_number`. Pages are numbered from 1 and the end value is exclusive, so a start of 3 with an end of 5 means pages 3 and 4. The quoted passage in `cited_text` adds nothing to the output token count.

*Known limitation.* Some older minutes are scans of paper. Images can't be cited, so a scanned PDF that has no extractable text can't be cited either. Reviewers should test the script with a PDF that contains real text.